User review of every result is a requirement that an admin can set in Claude Tag on the Enterprise plan. It applies to work that Claude does in a Slack channel with a user's personal connectors, which runs with that user's permissions and is recorded under their name. With the requirement in place, the user reviews each result before it posts.